**A colleague told me the Vasara plugin for Claude is purely a court-case search, with nothing for statutes or municipal documents. Is she right?**

No, Vasara has a separate group of tools for legislation and official sources. Its marketplace listing names `search-laws`, `search-legal-acts` and `search-legal-sources`, as well as `search-municipalities-documents`, `search-organization-documents` and `search-organization-websites`. These fit with what the plugin says it covers: Lithuanian national legislation, EU regulations and directives, and guidance from state authorities and municipalities. The tool list also contains `get-legal-research-instructions`. Court-case search is part of Vasara, but it sits alongside these seven tools.